On the museum's ticketing site that Lucía maintains, she wants to check what happens when the pointer merely rests over the calendar, with no button pressed. Her checks run through the browser tools of the Claude beta Messages API, and a click would change the state she wants to observe.

The tool for this is `mouse_move`, part of the `browser` toolset. It moves the pointer to a viewport coordinate and does not click. Its input type is `BetaBrowserMouseMoveInput`, and a call appears as a `BetaBrowserMouseMoveToolUseBlock` with `name: "mouse_move"`.

A viewport coordinate is a point in viewport pixels, in the same frame as a full-viewport screenshot. The description of `mouse_move` mentions only such a coordinate, whereas `left_click` and `middle_click` are described as working either at a coordinate or on an element by reference.